The Filesystems Working Group of the Model Context Protocol (MCP) is chartered to align MCP Resources, the primitive that addresses content by URI, with general filesystem semantics. Its goal is for MCP clients to have a single interface, usable efficiently, for discovering, retrieving and modifying filesystem-shaped resources across sources. Under its charter, the group will first determine which filesystem semantics suit MCP and then produce one or more Extensions Track SEPs (MCP proposals) that apply those semantics to Resources consistently.